Elena has both halves of her Python project running in the Claude Academy course "Claude with Amazon Bedrock": the program that offers document tools and the code that connects to it. Each seems fine so far, but she has not yet seen Claude answer a question using a real file.

Those halves are the MCP server and the MCP client, and the main application tests them together:

```bash
uv run main.py
```

She then asks: "What is the contents of the report.pdf document?" The expected flow in this project has four steps. Claude receives the list of available tools from the client. It decides to use the `read_doc_contents` tool. The client executes that tool on the MCP server. Finally, Claude receives the document contents and responds. The execution step belongs to Elena's client, which acts as the bridge between her application code and the server.